`anthropic-efs-${RoleDigest}-review` is the review role in the CloudFormation template for a customer-held Amazon S3 bucket with Enterprise Frontier Safeguards (EFS) on Claude Platform; the template fills in `${RoleDigest}`. Anthropic uses this IAM role to write, read and list review cases in `review-cases/`, to write summaries to `review-summaries/` and notices to `review-notices/`, and to read and list the customer's responses in `review-responses/`. The role cannot read a transcript. It also cannot write, change or delete the responses.